Fatima built a tailored permission set for her publishing house's editors and attached it to their directory group, which syncs to Claude Enterprise over SCIM. Nothing changed for the editors, even the next day.

Their role explains it. Custom role permissions apply only to members whose role is "Custom" in Organization settings > Members. The editors' identity provider (IdP) group is mapped to User through group-to-role mapping, so the custom role assigned to that same SCIM group has no effect. They get the User role's permissions instead.

Since her organization already uses group mappings, Fatima goes to Organization settings > Organization and access, maps the IdP group to "Custom," and saves. Members migrate on the next sync. She first confirms that each editor is in a group assigned to a custom role, because members migrated without that coverage lose access to all governed features.